# Two routes to a PowerPoint deck in Anthropic's financial-services agents

Anthropic's financial-services repository describes two ways for Claude to produce slides: editing a live document through Office tools, or writing a file with the pptx-author skill found at `plugins/agent-plugins/market-researcher/skills/pptx-author/SKILL.md`.

| | Live Office route | pptx-author route |
|---|---|---|
| Setting | Cowork plugin mode | Headless managed-agent (CMA mode) session with no open Office app |
| Mechanism | `mcp__office__powerpoint_*` tools | A short Python script using `python-pptx`, run with Bash |
| Result | The user's live document is edited, with review checkpoints | A `.pptx` file artifact on disk |
| Priority | Used whenever the tools are available | Fallback for headless runs |

The two routes are not ranked equally. According to pptx-author's own instructions, the presence of the `mcp__office__powerpoint_*` tools means Claude should use them and set the skill aside, since they work on the user's live document and include review checkpoints. The file route exists for sessions in which no PowerPoint application is open and the deck has to be handed over as a file.

Although the mechanics differ, the standards for slides are shared. The conventions in pptx-author mirror the live-Office `pitch-deck` skill. Among them is the rule of one idea per slide, where the title states the takeaway and the body of the slide supports it.